**Q: `client.Beta.Vaults.Archive(ctx, vault.ID)` looks complete to me, yet it doesn't build. What's missing?**

The third argument is missing. In Anthropic's Go SDK, archiving a Claude Managed Agents vault (the container that stores MCP server credentials for sessions) takes a context, the vault ID, and a params struct that you pass with no fields set:

```go
_, err = client.Beta.Vaults.Archive(ctx, vault.ID, anthropic.BetaVaultArchiveParams{})
if err != nil {
    panic(err)
}
```

Write `anthropic.BetaVaultArchiveParams{}` exactly like that, empty braces included. The method is in the beta namespace and returns two values, so discard the first with `_` if you only need to check the error.